**Moving a Claude workload on Bedrock from global routing to Australia or the US**

Suppose an application calls Claude on Amazon Bedrock (`bedrock-runtime`) from `us-west-2` with a `global.` model ID, and its owner wants Australian routing. Editing the model ID alone is not enough. The prefix becomes `au.`, provided the model takes that prefix, and the request also has to go to a region that `au.` covers, such as `ap-southeast-2`. For US routing, the prefix becomes `us.` and `us-west-2` can stay, since `us.` covers it. This pairing of prefix and matching AWS region is how a regional endpoint, also called CRIS, is used.